# Comparing Tool Families in the Lumonic Plugin for Claude

Lumonic, a Claude marketplace plugin for analyzing portfolio data and reporting, names each of its tools with a prefix that indicates its subject. Setting several families side by side shows how they differ in size and naming.

| Family | Count | Tools |
|---|---|---|
| Namespaces | 2 | `namespaces_list`, `namespaces_list_relationships` |
| Entities | 2 | `entities_list`, `entities_list_related` |
| Dimensions | 1 | `dimensions_list` |
| Schemas | 2 | `schema_groups_list`, `schema_list_properties` |
| Discovery | 1 | `discovery_search_properties` |
| LX expressions | 3 | `lx_validate`, `lx_resolve`, `lx_traceback_url` |
| Reporting | 3 | `reporting_entity_status`, `reporting_period_summary`, `reporting_reminder_targets` |
| Teams | 2 | `users_list_cluster_team`, `users_list_entity_team` |
| Resources | 2 | `resources_list`, `resources_read` |
| Skills | 2 | `skills_list`, `skills_read` |

The first five rows hold eight tools in total. Seven of them have "list" in the name; the exception is `discovery_search_properties`, which is named for searching.

Reporting and LX are the largest families in this table, with three tools each, and neither contains a tool with "list" in its name. The LX names end in validate, resolve, and traceback URL, while the reporting names end in entity status, period summary, and reminder targets.

Resources and skills mirror one another exactly, each offering a list tool and a read tool. The team tools are the one family here whose prefix, `users`, differs from its subject, and the word "team" appears at the end of both names instead.